**Initial response in the Claude Cookbook weather example (Claude Sonnet 5.5)**

The single-tool weather example in the Claude Cookbook notebook "Extended thinking with tool use" calls Claude Sonnet 5.5 with adaptive thinking and asks whether a Paris dinner should move indoors. Its first response had stop reason `tool_use` and three content blocks. A signed thinking block came first, a text block explaining what Claude would check came second, and a `tool_use` block requesting the mock `weather` tool came third.

```text
Block 1: Type = thinking
Signature available: True
Block 2: Type = text
Block 3: Type = tool_use
Tool: weather
Tool input: {'location': 'Paris, France'}
```